A warehouse inventory assistant reaches its stock database through an MCP server. The developer labeled that server `localhost:8080` in the request, copying the address from an early prototype. The label worked on Claude Sonnet 5, but on Claude Opus 5.6 the request returns a 400 error.

The MCP connector is the Claude Platform feature that connects a request to MCP servers, each declared under a name in `mcp_servers`. Claude Opus 5.6 rejects some of these names, and `localhost:8080`, which contains a colon, is one of them. This is a breaking change for code coming from Claude Opus 4.1 through Claude Opus 5.5, Claude Sonnet 5, or Claude Sonnet 5.5.

Short names made of ASCII letters, digits, hyphens, and underscores, such as `example-mcp`, need no change. Renaming the server to `inventory-db` in both `mcp_servers` and `tools` fixes new conversations.